Each semester, a teaching assistant named Kofi sets up named sets of students inside a Zoom Team Chat channel, checks who belongs to each and deletes them when the course ends. He would like a script to do it.

These sets are channel mention groups. The partner-built Zoom plugin for Claude, found in anthropics/knowledge-work-plugins, includes a granular OAuth scopes reference that gives the permission string for each Zoom endpoint. For mention groups, creating one uses `team_chat:write:mention_group` and deleting one uses `team_chat:delete:mention_group`. A single read scope, `team_chat:read:mention_group`, covers two endpoints: "List channel mention groups" and "List the members of a mention group."

Every one of these has an `:admin` variant, for example `team_chat:write:mention_group:admin`. Kofi's script needs the write scope at the start of term, the read scope for checking groups and their members, and the delete scope at the end.